Two leads sit side by side in a commercial cleaning company's HubSpot account. One has a headcount on file but no industry, and the other has an industry but no headcount. The owner asks which one earns more for being the right kind of company.

Under the HubSpot scoring model of the lead-triage skill, part of Anthropic's Small Business plugin, company fit compares each lead with the ideal customer profile (ICP), the target industry and size. A lead earns 25 points when industry and size both match, 15 when size matches and industry is unknown, and 12 when industry matches and size is unknown. It earns 5 when neither matches or both are unknown. Assuming each known value matches the ICP, the lead with the headcount scores 15 and the lead with the industry scores 12.